# Comparing the Five Recruiting Metrics in `recruiting-pipeline`

The `recruiting-pipeline` skill, part of the HR plugin in Anthropic's anthropics/knowledge-work-plugins repository, gives Claude five metrics to track. They are measured against a pipeline of six stages that run in this order: Sourced, Screen, Interview, Debrief, Offer, Accepted.

| Metric | The skill's definition |
|---|---|
| Pipeline velocity | Days per stage |
| Conversion rates | Stage-to-stage drop-off |
| Source effectiveness | Which channels produce hires |
| Offer acceptance rate | Offers extended vs. accepted |
| Time to fill | Days from req open to offer accepted |

Two of the five are counted in days, and they differ in scope. Pipeline velocity looks at each stage separately. Time to fill covers one long interval, which begins when the requisition (req) opens and ends when the offer is accepted.

Another two compare counts. Conversion rates capture the drop-off from one stage to the next, for example from Screen to Interview or from Debrief to Offer. Offer acceptance rate is narrower, since it sets the offers that were extended against the offers that were accepted, which involves only the last two stages.

Source effectiveness stands apart from the other four. It concerns neither duration nor drop-off between stages. It asks which channels produce hires, so the outcome it looks at is a hire.